**Screening 250K+ claims in anthropics/healthcare**

At 250K+ claims, the documented design of the anthropics/healthcare fraud-detection skill keeps claims inside DuckDB tables. The adjudicate and synthesize agents do not get the whole sweep; they ask for one NPI at a time when they need it. Every `dNN-*.js` detector writes its findings through a join against reference tables that already exist:

```
CREATE TABLE findings_dNN AS SELECT … FROM claims JOIN <ref>
```

Small corpora take the simpler path, in which detectors loop over an in-memory array supplied by `loadCorpus`.